Where do the instructions go? A developer building a garden design service has written grading criteria for planting plans, but she sees no obvious slot for the actual request and is about to send it as a separate chat turn.

In Claude Managed Agents (beta), the `user.define_outcome` event has a `description` field for this. It is a string stating the task, and it is what the agent works toward, so a separate `user.message` is normally unnecessary. The `rubric` beside it says how the result is graded.

```python
{
    "type": "user.define_outcome",
    "description": "Produce a spring planting plan for a shaded courtyard",
    "rubric": {"type": "text", "content": RUBRIC_MD},
}
```

A generally worded outcome, such as "fixes the reported bug", is the exception. There the report goes first as a `user.message`, then the outcome, in one `initial_events` array.